A team that has Claude writing code from Slack through Claude Tag may want that code checked for injection flaws, cross-site scripting, or secrets hardcoded into files. Anthropic provides a plugin (a bundle of reusable instructions called skills) for this purpose, and it makes Claude review its own changes, point out problems, and propose fixes. Commits and pushes still go through even when something is flagged, because the plugin has no power to stop them. Its name is **Security Guidance**, and it stays off until someone adds it.